**Lab notebook (example): a TypeScript log-analysis agent that kept running out of room**

*October 2, 2025, morning.* The agent calls a log-search tool dozens of times per investigation on the Claude API. Three problems so far: my tool loop is fragile, old search results fill the context, and each new conversation starts with no knowledge of yesterday's findings.

*Tool loop.* I replaced it with the tool runner from the TypeScript SDK's tool helpers. These shipped in beta on September 17, 2025 for both the TypeScript and Python SDKs. The runner automates tool handling in the conversation, and the helpers also provide type-safe input validation, so tools are simpler to create and execute.

*Context filling up.* Context editing came out in beta on September 29, 2025, with strategies that manage conversation context automatically. Its first release supported one thing, and it matches my problem: clearing older tool results and calls when the conversation approaches token limits. The stale log dumps are older tool results.

*Lost findings.* Context editing does not address this, because it concerns the context of a conversation. The memory tool, another beta from September 29, is the feature that lets Claude store information and consult it across conversations. Confirmed root causes are the information worth storing.

*Afternoon.* I also had a helper that estimated input size so I could decide how many tokens to request for the final report. The stop reason `model_context_window_exceeded`, introduced on September 29 as well, makes that step unnecessary: it allows requesting the maximum possible tokens without calculating the input size. I removed the helper and added handling for the new stop reason in the code that inspects why a response ended.